An access administrator at a university has granted a new automated assistant its roles and confirmed that each permission is properly approved. Her alerts watch for break-ins that use software flaws. A colleague asks whether anything is left uncovered.

Anthropic's article "Zero Trust for AI agents" names two gaps in such a setup. First, it says that traditional access controls won't prevent AI agents from misusing legitimate permissions. The permission is valid in that case, and the problem lies in how the agent uses it. Second, the article says monitoring needs to account for attacks designed to succeed through persistence rather than exploitation. Alerts like hers, which look for exploitation, address only one of those two routes. Anthropic ties these concerns to agents' autonomy to interpret goals, select tools, and execute multi-step operations.